**Q: How does Anthropic's Compliance API deliver a specific version of a Code Artifact, and what happens when that version has several files?**

A: The content of the version is streamed as the response body, in chunks and with no `Content-Length`:

```
GET /v1/compliance/apps/code/artifacts/{artifact_id}/versions/{version_id}
```

With `multi_file_format=zip`, a version that has more than one file comes back as a ZIP archive of its files. One exception applies: the ZIP behavior does not cover a version of a Claude Doc or a Claude Sheet, meaning an Artifact whose `artifact_type` is `claude_docs` or `claude_sheets`. The `artifact_id` in the path names the Artifact, and `version_id` picks the version.